**Two services, same Files API call, different response shapes**

*Odd one. Our older service and our newer one both call the Claude Files API successfully, yet the responses are shaped differently. The older one sends `files-api-2025-04-14`. Related?*

Very likely. The Files API is out of beta and needs no beta header. Requests that still send `files-api-2025-04-14` keep working, but they get the old beta response shapes. The Skills API behaves the same way: it is out of beta, and requests that still carry `skills-2025-10-02` succeed with the old beta shapes.

So when you drop the header from the older service, check its response parsing in the same change. One header is still required in this area: filtering `files.list` by `scope_id` for a Managed Agents session needs `managed-agents-2026-04-01`.